Lena, an IT administrator, gets a ticket: a developer's multi-agent job in the Desktop Code tab failed at the usage limit instead of waiting. The developer was working in a WSL session.

The job is a Claude Code dynamic workflow, a script coordinating many subagents. In the Code tab (v2.1.319 or later), a run pauses at a claude.ai usage limit only in a local session the person started there, on a subscription without usage-based billing. The affected agent fails instead in these cases:

- an SSH, WSL, or scheduled task session
- a session started from Remote Control
- a session started through a corporate launcher
- any session while `CLAUDE_CODE_DISABLE_NONESSENTIAL_TRAFFIC` is set

WSL explains this ticket. Lena tells the developer to ask Claude to relaunch the workflow once the limit resets.